**Checks before trusting a comparison**

A restaurant-reservation voice agent is tested on two Claude models, and the results table takes its model names from a config file. Several rows have blank token counts, and the harness quietly retries failed cases.

Neither arm (one side of the comparison) is evidence yet. In a Claude cost search, serving identity and wiring are verified first:

- Record the model id from the Claude API *response*, not from the config.
- Confirm that usage fields are present for every case.
- Run on an eval surface that reports those fields.
- Disable any auto-retry scoring that passes a case on either attempt.

The developer logs the id returned with each response, moves to a harness that reports usage per case, turns off the pass-on-either-attempt scoring and reruns both arms. A result without these wiring receipts is not evidence.